When an organization records where it stands on a particular security control in claude.ai, Anthropic saves the most recent such record for that control. The saved data comes in two pieces, called the fields and the comment. The record itself is known as a Security posture attestation, and the place where someone creates it is the Security posture page.